No human typed the forecast that a weather tool returned, but in a Claude Messages API conversation it still travels with `"role": "user"`. Claude's request to run the tool sits one message earlier, under `"role": "assistant"`. That earlier message contains the `tool_use` block, while the user-role message after it contains the `tool_result` block:

```json
{
  "role": "user",
  "content": [
    {
      "type": "tool_result",
      "tool_use_id": "toolu_01T1x1fJ34qAmk2tNTrN7Up6",
      "content": "Morning fog, then sun. High of 64°F, wind 15 mph."
    }
  ]
}
```